**`hs_timestamp` (HubSpot engagement property)**

`hs_timestamp` is a property that appears on every HubSpot engagement type: calls, emails, meetings, notes and tasks. The HubSpot CRM API reference in the `hubspot` plugin of anthropics/claude-tag-plugins states that it is required on create. Its value may be written in either of two formats, ISO-8601 or epoch milliseconds. A note created with an ISO-8601 value looks like this:

```
POST /crm/v3/objects/notes
{"properties": {"hs_note_body": "Sent the proposal", "hs_timestamp": "2025-01-15T10:00:00Z"}}
```